By mid-afternoon, a freelance web developer has six terminal tabs open, a pane layout he set up that morning, and no clear memory of which coding assistant he meant to check next. Anthropic described this exact difficulty when it announced agent view for Claude Code on May 11, 2026. In its account, people who ran agents in parallel before had probably been handling "multiple terminal tabs, a tmux grid, and an overloaded mental ledger of what you need to tackle next." Agent view is Anthropic's answer: one place to manage all Claude Code sessions. Rather than tracking the state of each agent in his head, the developer can run `claude agents` and read it from a list that shows which sessions are waiting on him.